Every fifteen minutes, a scheduled job at a kitchen appliance maker asks for new employee conversations with Claude and loads them into a dashboard of common support topics. The developer who owns it wants data to arrive on its own, without a timer.

The job polls the Compliance API, and Inference hooks offer a push-based alternative. The feature is available only to Claude Enterprise organizations. Anthropic sends a signed HTTPS `POST` with the conversation transcript to your server for each governed request. An archiving server returns `{"action": "allow"}` every time and persists the payload after responding, so transcripts are captured in real time without being policed.

Host the server at a public `https://` URL on port 443 and have an administrator set it as the endpoint. Unlike a polling job, it must answer promptly: a timeout is a webhook failure, and the failure handling setting decides whether that request is blocked.